Docker Compose operators restoring a 0.20.0 or later backup of self-hosted Claude Managed Agents should halt scheduled deployments before the server comes up. Otherwise those deployments run on the backup's schedules, whatever anyone changed afterward. From the old Compose directory, send the pause statement to the database through `docker compose exec`:

```bash
docker compose exec -T postgres sh -c 'psql -U "$POSTGRES_USER" -d "$POSTGRES_DB" \
    -c "UPDATE deployments SET paused = TRUE, next_run_at = NULL WHERE archived_at IS NULL AND NOT paused RETURNING id"'
```

Hold on to the IDs that appear in the result, as they identify each deployment you just paused.